Between shifts, a bus driver asks Claude for help finding a dinner reservation for her anniversary. She hasn't studied which outside apps work with Claude and doesn't want to hunt through a list to pick the right one.

She doesn't have to. With its connector expansion on April 23, 2026, Anthropic changed how connectors show up in conversations in the Claude apps. A connector gives Claude access to a service on the user's behalf, and Claude now suggests the right app for what the person is doing. Anthropic's examples were finding a reservation, adding to a grocery cart and identifying a flight. The suggestion comes from what the user has told Claude: her preferences, her context and the conversation itself. She describes what she wants, and the suggestion appears inside that same conversation.